**Q: My C# console app streams from the Claude tool runner, but I only want the words Claude writes on screen. How do I pull the text out of the events?**

Filter each event in two steps: first check that it is a content block delta, then check that the delta holds text. The C# SDK offers `TryPickContentBlockDelta` and `TryPickText` for this. With a runner from `client.Beta.Messages.ToolRunner(...)`, the beta helper that runs your tools and loops with Claude, write:

```csharp
await foreach (var stream in runner.Streaming())
{
    await foreach (var streamEvent in stream)
    {
        if (
            streamEvent.TryPickContentBlockDelta(out var deltaEvent)
            && deltaEvent.Delta.TryPickText(out var textDelta)
        )
        {
            Console.Write(textDelta.Text);
        }
    }
    Console.WriteLine();
}
```

Only events passing both checks reach `Console.Write`, and `textDelta.Text` carries the piece of text to print.